`ANTHROPIC_AUTH_TOKEN`, like `ANTHROPIC_API_KEY`, overrides a saved login when it is exported in the shell that runs the Anthropic Terraform provider (beta). In that case the provider uses the variable and not the profile, the named configuration file that `ant auth login` saved. To make the profile take effect, remove whichever variable your shell exports:

```bash
unset ANTHROPIC_API_KEY
unset ANTHROPIC_AUTH_TOKEN
```